**Accept edits mode and `mv` in Claude Code**

Accept edits mode, one of Claude Code's permission modes, changed in version 2.1.340 to ask before every `mv` command. The change affects headless, background and scheduled runs that use this mode, which now need an allow rule, a permission rule that permits the command. The changelog offers this example of such a rule:

```
Bash(mv *)
```